An accountant named Paolo, whose firm is on the Claude Team plan, built a month-end checklist for Claude. He opens claude.ai to add it to his account and finds no way to upload it.

The checklist is a custom skill, a folder with a `SKILL.md` file of instructions. A person can upload one to their own account in claude.ai or the Claude desktop app. Team and Enterprise plans add conditions:

- Skills must be turned on.
- The **User-created skills** or **Members can create plugins** toggle must be on for the organization.
- On Enterprise only, a member with custom roles needs at least one that includes **Create skills**.

When the toggle or a role blocks uploads, the upload choice is missing, which matches what Paolo sees. On his Team plan the toggle is the setting to check, and he asks an Owner to change it.